"Connect AI payments" is the placeholder text on the billing tab of a legal-intake chatbot builder. The developer wants to replace it with proper wording and add the Claude logo, and she is unsure what governs the logo's use there.

The control she is building is the Linked billing button of Claude Platform OAuth, and it has one phrase: **Link your Claude organization**. That text replaces the placeholder. How she may use the Claude name and logo on this button is set out in the Linked Billing Beta Terms at https://www.anthropic.com/legal/linked-billing-terms. The Linked Identity Terms are the ones cited for the separate sign-in button.

Claude Platform OAuth is a Beta Service. Its endpoints, parameters and behavior can change during the beta, and it might not be suitable for production use.